**Why did my Cowork task get only one folder?**

*My project has several folders, but a task from New got just one.*

With Claude Desktop on an organization's own model provider, a task started from **New** gets that one folder and the project's files alone in three cases: a link or another app has opened New at the project's folder since you started Claude, a link supplied words of your message, or the folder is one you have to add again. If two projects share a first folder, the task gets only the folder, and Claude isn't told.

To use another folder, add it to the task, or start the task from the project's page.